**What are my options for authenticating Claude Code Action with Claude?**

Claude Code Action (the `anthropics/claude-code-action` GitHub Action) supports four authentication methods:

1. The direct Anthropic API, which is the default
2. Amazon Bedrock with OIDC authentication
3. Google Vertex AI with OIDC authentication
4. Microsoft Foundry with OIDC authentication

OIDC stands for OpenID Connect. A workflow that talks to Anthropic directly uses the first method, which is the one Claude Code Action treats as its default. The remaining three send requests to Claude through a cloud provider, and all three of those providers authenticate with OIDC.